**My MCP App's sign-in tool has `_meta.ui.visibility` set to `["app"]`, so the model can never see the token. That makes it safe, right?**

No. That setting tells clients not to offer the tool to the model, but you shouldn't rely on it to keep a token secret in any client. A client can still let the model call the tool. The token can then enter the conversation, and anyone who obtains it there can exchange it for a session until it expires.

When you sign users in to a website embedded in an MCP App in Claude, make the token short-lived and single-use. If your sign-in pages can be framed, you can show a sign-in form inside the frame instead, and no token passes through a tool.